**Q: Quick list, please: on which Claude models do thinking blocks arrive blank if I never touch the display option?**

These models use `"omitted"` as the default for `thinking.display`, which leaves thinking blocks empty:

- **Fable:** Claude Fable 5, 5.1 and 5.2
- **Mythos:** Claude Mythos Preview, 5, 5.1 and 5.2
- **Opus:** Claude Opus 4.7, 4.8, 5, 5.5 and 5.6
- **Sonnet:** Claude Sonnet 5, 5.5 and 5.6
- **Haiku:** Claude Haiku 5.5

To read a summary of the reasoning on any of them, ask for it in the Claude API request:

```json
{"thinking": {"type": "adaptive", "display": "summarized"}}
```

Only Claude Opus 4.6, Sonnet 4.6, Opus 4.5 and Haiku 4.5 default to `"summarized"`.